**Comparison: what Claude Code 2.1.345 added by surface, and which version each feature needs**

Some features in the Claude Code 2.1.345 changelog depend on a minimum Claude Code version or appear only in certain sessions.

| Surface | Change in 2.1.345 | Condition |
|---|---|---|
| Claude Code on the web | Message box in a running subagent's panel | Most new cloud and Remote Control sessions; Remote Control needs v2.1.339 or later |
| Claude Code on the web | "Retry on any runner" for admins | A queued session in a self-hosted environment is being kept off runners that already failed it |
| Claude Code on the web | The `/autocompact` size is saved | Most later cloud sessions on the same model; a terminal or VS Code needs v2.1.340 or later |
| Remote Control | Fast mode switch in the model menu at claude.ai/code | Sessions where fast mode is available; v2.1.340 or later |
| Claude Tag in Slack | Moved from beta to generally available | Team and Enterprise plans |

The two Remote Control features have different minimums. A computer on v2.1.339 meets the requirement for the subagent message box, while the Fast mode switch needs v2.1.340.

Several of these rows have a neighbor in the earlier 2.1.341 release. Compaction, in which Claude Code writes a summary, became faster then, because `/compact`, auto-compact and `/rewind` started writing it directly with no draft first. Finished agents began usually staying ready for up to 4 hours instead of one while the agents view is open. Claude Tag received a read-only level for github.com repositories in admin settings, which lets Claude read a repository from Slack without being able to push or comment.